**Q: Claude Cowork's recon draft is accurate, but the layout isn't ours and it flags tiny differences I don't care about. Any fixes?**

Two practices address those problems. For the layout, drop last month's recon workbook into the working folder, and Claude Cowork matches its tab structure, column names, and tie-out cells. For the small differences, set a rounding threshold by adding a line to the prompt:

```
treat anything under $25 as rounding
```

With the threshold stated, those items land in the rounding category and you aren't clearing pennies by hand. The $25 figure is an example, so use the amount that suits your close.